To search and validate diagnosis and procedure codes from Claude Code, first add the marketplace with `/plugin marketplace add anthropics/healthcare`, and then install the plugin with `/plugin install healthcare@healthcare`. A restart of Claude Code follows the installation. After that, the `/mcp` command should show the ICD10 Codes server as connected, which confirms that the ICD-10 integration is set up.